# A session under Claude Code's HIPAA settings example, stage by stage

This timeline follows a Claude Code (local mode) session on a computer where `settings-hipaa.json`, the sample from the anthropics/claude-code repository, is deployed as `managed-settings.json`. The sample requires Claude Code v2.1.285 or later.

**At launch.** In a terminal, the values in the managed `env` block overwrite the shell. If Claude Desktop or a runner starts the session, its launch environment takes precedence instead.

**At startup.** Three conditions apply:

- `forceLoginMethod`, `forceLoginOrgUUID`, `allowedProviders` and `cleanupPeriodDays` are the four keys from the setup page for a HIPAA-ready organization. With them, Claude Code (local mode) refuses cloud providers, LLM gateways, custom base URLs and sign-ins to other organizations.
- `forceRemoteSettingsRefresh` makes it exit when it can't fetch fresh server-managed settings. This check happens at startup only, and only in sessions that fetch server-managed settings.
- The `sandbox` block makes it exit when the sandbox can't start.

**When Claude runs a Bash command.** The command starts in the sandbox. Credential files and variables are hidden from it, and only managed settings can list the hosts that it reaches.

**When a command falls under an exception.** Two kinds run outside the sandbox: commands that match a developer's own `excludedCommands` entries, and commands that the developer types at the `!` prompt.

**Throughout the session.** The `env` block routes traffic through the organization's proxy and sends OpenTelemetry metrics and events to its collector. Prompt text, response text, tool details, tool content and raw API bodies are turned off in those exports. Error reports, `/feedback`, the feedback survey and `/install-github-app` are off as well.